The `status` field in a Claude Enterprise MCP tunnel's `mcp-proxy` log holds your MCP server's response. Read it on the `request completed` line whose `request_host` is the connector's hostname.

- `200` or `202` at the time of the request: the tunnel works.
- `401` before sign-in: this is normal.
- Another status, or no line at all for the call: find where the request failed.